The term account-level activity describes a Compliance API Activity Feed entry that belongs to a member's account rather than to one organization. Such an entry has `organization_id` set to `null`. The feed records it only when the member's email address is on a domain that the parent organization has verified, and returns it only to a key for the parent organization. An organization that has no parent organization does not receive account-level activities at all. Entries recorded for members on other domains until about 17:00 UTC on November 13, 2026 stay in the feed.